# Test plan: hostile fixtures for an eval page generator

Hand-written pages in the `claude-api` skill's eval and hillclimb workflow are generated by a script. These fixtures check such a script against the workflow's defaults. The flow directory is the folder that holds the flow's eval files.

| Fixture | Expected result |
|---|---|
| Tag `<b>urgent</b>` in a table cell | Shown literally |
| Id containing `"` placed in a `title` attribute | The attribute stays intact |
| Case text with `<` inside embedded JSON | Written as `\u003c` in the `<script>` block |
| Model-written SVG | Displayed through `<img>` and in no other way |
| `ref` of `../other/a.txt`, `/tmp/a.txt` or a URL | Not read, inlined or linked |
| `ref` naming a symlink | Not read, inlined or linked |
| `ref` naming a regular file inside the flow directory | Accepted |

The first two rows exercise the single escape function that handles every value, in text and attributes alike; `build-report-lite.mjs` is the model to copy. For an inputs review page, repeat the path rows against the directory the inputs came from, which is the boundary for that page.

Two searches of the generated file complete the plan. Embedded JSON must be rendered with `textContent`, so look for any `innerHTML` that handles it. Then confirm that no CDN script, font or image is referenced and that a `Content-Security-Policy` meta tag holds exactly this value:

```
default-src 'none'; script-src 'unsafe-inline'; style-src 'unsafe-inline'; img-src data:
```

Finally, open the page from `file://`. It should work there in full, with the eval data remaining on the machine.